Claude Managed Agents does not support task budgets. A task budget is a beta, advisory token allowance for a full agentic loop, set in `output_config.task_budget` on Messages API requests to supported models, and it is not available in Managed Agents. The Claude Platform feature to use there instead is session budgets, which is how spend is capped in Claude Managed Agents.